Marguerite trains new hires in a corporate development group. During a practice session, a trainee asks her what happens if he starts the memorandum shortcut and forgets to say which business it is for.

The shortcut is `/cim` in the Investment Banking plugin from Anthropic's GitHub repository anthropics/financial-services, and it drafts a Confidential Information Memorandum (CIM). Its instructions to Claude cover both cases:

```
If a company name is provided, use it. Otherwise ask the user for the target company and available source materials.
```

When the trainee types a name after `/cim`, Claude is told to use that name. When he types `/cim` alone, Claude is told to ask him for two things: the target company and the source materials that are available. Marguerite advises him to have both answers ready if he leaves the name off.